**One citation, one or more sentences**

A claim that rests on two neighboring sentences of a plain text document does not require two citations in the Claude API. The loyalty program answer in the Claude Cookbook citations notebook, which runs `claude-sonnet-5-5`, shows both sizes. Its first citation quoted the sentence about earning 1 point per dollar together with the next sentence about the $5 reward at 100 points. The citations on point expiry and on checking a balance each quoted one sentence. All three were `char_location` citations, whose `cited_text` field can hold one sentence or a consecutive run of them.